**The first workflow run and release rollback**

The first workflow run on a self-hosted Claude Managed Agents server limits which releases can start on its database. A workflow run is the background execution of an agent-written script under dynamic workflows (beta). Once one has happened, even if it failed, releases that predate dynamic workflows can't start on that database. Rolling back to such a release means restoring a backup from before the run, and any later changes are lost. Turning off dynamic workflows prevents the first run.